**Extra `screenshot` call at the end of nearly every turn: bug or normal?**

*My logs from the computer use tool (`computer_toolset_20260801` on `claude-opus-5-6`) show click, type, screenshot, again and again. I never requested that last call.*

That pattern is normal. A response holding several computer `tool_use` blocks is called a batch action, and on models that support this toolset, `claude-opus-5-6` included, Claude typically closes a batch with `screenshot`. The image lets it observe what the earlier actions did before it determines the next step. Run the call in order like the others, unless an earlier action in the batch failed, and answer it with an image in a `tool_result` carrying `"toolset_name": "computer"`. "Typically" doesn't mean always, so your code should also handle batches with no closing screenshot.